**Q: I keep seeing "Common Room" in the Claude plugin marketplace. What does it actually do?**

Common Room is a plugin listed in the Claude marketplace on claude.com. According to its listing, it turns Common Room into a "GTM copilot," with GTM standing for go-to-market work. In practice the listing names three core jobs. You can research accounts and contacts, prepare for calls with attendee profiles and talking points, and draft personalized outreach. That outreach covers three channels: email, LinkedIn, and phone. The listing page includes an "Add to Claude" button for adding the plugin.